**Carrying shell state from one command to the next**

Suppose one tool call in a Claude API conversation changes directory, a second sets an environment variable, and a third creates a file. A fourth command should start in that directory, see that variable and find that file. This works when the developer's application runs all four commands inside one bash process that it leaves running between tool calls. That long-lived process is the session behind the bash tool, `bash_20250124`, the client-side tool through which Claude requests shell commands for the application to execute.